**My sidebar mixes the coordinator's direct helpers with dozens of threads from a dynamic workflow. What can I group them by?**

Use `workflow_run_id`, which Claude Managed Agents (beta) puts on every `session.thread_created` event in the session stream. Dynamic workflows let an agent start a run that handles work with many pieces, such as hundreds of documents, and the run creates its own threads. For one of those threads, the field holds the run's id. For any other thread, such as a subagent the coordinator delegated to directly, it is `null`.

So file each new thread under its `workflow_run_id` when there is one, and under a general heading when it is `null`. The `session_thread_id` and `agent_name` on the same event give you the row's key and label.